The Skills API is the Claude Platform interface for working with Agent Skills, the folder-based skills that use the `SKILL.md` format. Its path is `/v1/skills`. Projects that were built around `skills-2025-10-02` can follow migration steps that exist for moving away from that identifier, so both the endpoint path and the migration are worth knowing when maintaining skill-related code.